The pod spec for a hiking app's trail-description writer was prepared by the platform team, and the Python developer now needs the smallest program that gets a reply from Claude inside that pod on a self-managed Kubernetes cluster.

Because the pod uses Workload Identity Federation (WIF), which exchanges a projected service account token for an Anthropic access token, the client takes no arguments. The Anthropic Python SDK picks up `ANTHROPIC_IDENTITY_TOKEN_FILE`, `ANTHROPIC_FEDERATION_RULE_ID`, `ANTHROPIC_ORGANIZATION_ID`, `ANTHROPIC_SERVICE_ACCOUNT_ID`, and `ANTHROPIC_WORKSPACE_ID` from the pod's environment.

```python
import anthropic

client = anthropic.Anthropic()

message = client.messages.create(
    model="claude-opus-5-6",
    max_tokens=1024,
    messages=[{"role": "user", "content": "Hello, Claude"}],
)
print(next(block.text for block in message.content if block.type == "text"))
```

This sends one message to `claude-opus-5-6` and prints the first text block of the reply. The SDK reads the token file at each exchange and refreshes the access token on its own.